Two engineers run a code-review bot in a single Azure Kubernetes Service (AKS) cluster. They want keyless access to Claude, but trading the pod's token with Microsoft first feels like an extra moving part, and they wonder whether the cluster's own token is enough.

It can be. Anthropic's Workload Identity Federation lets an AKS pod skip the Microsoft Entra exchange and present the Kubernetes-projected service account token directly. What changes is the federation issuer, the record telling Anthropic who signs the tokens. On the direct route they register the AKS cluster's OpenID Connect (OIDC) issuer with Anthropic instead of their Entra tenant, following the WIF flow for Kubernetes.

The other option is Entra Workload Identity. There the pod redeems the projected token for an Entra-issued access token and passes that to the Anthropic SDK, with the Entra tenant registered as the issuer.